`attachments` was added to the `UserPromptSubmitHookInput` type in version 0.3.348 of the Claude Agent SDK for TypeScript. The field holds the images and documents that were sent with the prompt, and it gives a file path for each image. A hook that receives this input can therefore see what accompanied the prompt's text.